# How to convert a blocking subagent harness for Claude Fable 5.1

Suppose your coding agent uses Claude Fable 5.1 as its lead agent, the model that splits up a task and delegates parts to helper agents called subagents. Today one tool launches a subagent and holds the lead until that subagent is done. Freeing the lead takes three changes to the harness, the code you write to run tools and build the conversation.

**Step 1: Make the launch tool return at once.** When Claude Fable 5.1 calls the tool that starts a subagent, kick off the work and respond immediately. The response no longer contains the subagent's findings, because they do not exist yet. The lead now has control and can turn to something else, such as editing a different module.

**Step 2: Deliver finished results as `user` messages.** The findings need a new route back. Once a subagent has completed, pass its result to the lead in a later `user` message. Do this for each subagent when its result is ready.

**Step 3: Add a wait tool.** There are moments when the lead needs an outstanding result before it can do anything useful, for example when its next edit depends on what a subagent found in the test suite. Define a second tool, separate from the launcher, that Claude Fable 5.1 can call to wait for a result.

| Harness piece | Before | After |
|---|---|---|
| Launch tool | Blocks until the subagent ends | Returns immediately |
| Result delivery | In the launch tool's response | In a later `user` message |
| Waiting | Forced on every delegation | A separate tool that the lead calls |